A data analyst runs a small script hundreds of times a night, and each run asks Claude Code one throwaway question with `claude -p`. Nobody ever reopens those sessions, so she added a cleanup job that deletes the saved conversation files every morning.

Claude Code can avoid writing those files at all. When `CLAUDE_CODE_SKIP_PROMPT_HISTORY` is `1`, neither prompt history nor session transcripts are written to disk. The setting works in interactive sessions, in non-interactive `-p` runs, and in Agent SDK sessions, and ephemeral scripted sessions like hers are the case it suits.

```bash
export CLAUDE_CODE_SKIP_PROMPT_HISTORY=1
claude -p "Summarize the columns in today's export"
```

Because she exports the variable inside the script, her everyday terminal sessions keep saving their history as usual.